Shared mailbox search in Claude's Microsoft 365 connector works with a work or school account. Claude can search a shared mailbox, or another person's mailbox, provided you have delegate access to it in Microsoft 365. Identify the mailbox by putting its email address in the request, for example "Search support@example.com for messages about the renewal". When your access covers the inbox rather than the whole mailbox, Claude searches the inbox.